A call whose newest result has no Claude response after it shouldn't receive a second result stacked behind the first. With async tools on the Claude Messages API, this comes up when slow work is cut short right after the application stored a `"running"` result. The `failed` result that ends the call overwrites that last result. A progress update, meaning a later running result that carries output, vanishes in the swap unless its output is carried over into the new `content`.